# Worked example: one long Claude Code session on a laptop

Priya spends an afternoon refactoring with Claude Code, and five requests hit trouble.

1. **The laptop sleeps just after she sends a prompt.** Claude Code treats a connection broken by sleep as it treats a dropped one and retries at the same points. Once the retry label gives the specific reason, it says `Connection lost while your computer was asleep`. Had the turn ended after Claude finished thinking but before any text or tool call, she would have read `Your computer went to sleep before a response was produced`.

2. **A stream goes quiet.** The response headers arrived, but none of the response followed. Claude Code aborts the connection and streams the request again, at most once. The same rule covers a stall after thinking and before any text or tool call, where a second stall ends the turn with `The response stalled before a response was produced`.

3. **The API's output content filter stops a streaming response.** Claude had neither finished thinking nor started text or a tool call, so Claude Code re-sends once within its retry budget. This time the second response passes. A second block would have shown "Output blocked by content filtering policy".

4. **The conversation grows long.** A request is rejected because the input plus `max_tokens` exceeds the context limit. An identical re-send would fail again, so Claude Code lowers `max_tokens` and retries. Later the conversation nearly fills the context window and no reduction fits, so Claude Code compacts instead. It also compacts when a retry can't shrink `max_tokens` further.

5. **The connection drops after the final answer is complete.** Nothing is retried. As with a server error or stalled stream at that stage, Claude Code keeps the complete response and the turn ends normally.